A C# worker that writes captions for a photo agency passes its startup health check, then throws on the first image it sends to Claude. The deployment has a typo in the name of the saved credentials it points to, and the `try` block around client creation never caught it.

In the C# SDK v13, which uses API version `2026-10-21`, a client with no credential passed in code looks at the environment when it is first used. An `ANTHROPIC_PROFILE` that names a profile that doesn't exist therefore throws from the first request and no longer from the constructor. The error handling belongs around that first request.

An empty `ANTHROPIC_API_KEY` or `ANTHROPIC_AUTH_TOKEN` counts as unset in v13. If the deployment leaves both blank, the client moves on to `ANTHROPIC_PROFILE`, so the misspelled name still takes effect.